**Which balance does Agent SDK usage hit first?**

*I have usage credits enabled on my Max plan and I've also claimed the monthly Agent SDK credit. When my agent runs, which one gets charged?*

The monthly Agent SDK credit gets charged first. On a Claude plan, Claude Agent SDK usage draws from that credit before any other source. While some of the monthly credit remains, your agent's requests are paid from it and your usage credits aren't touched by them. Only after the monthly credit runs out does additional Agent SDK usage move to usage credits, at standard API rates, and that happens only when usage credits are enabled, as yours are. This order applies to eligible Pro, Max, Team, and Enterprise users starting June 15, 2026.